Going through a colleague's configuration file, Tomás finds several long identifier strings with no comments. He needs to work out which of them refers to the store holding the credentials for the team's agents.

The prefix tells him. In the Claude API's Managed Agents beta, a vault stores credentials for use by agents during sessions, and every vault has a unique `id` that starts with `vlt_`. An example is `vlt_011CZkZDLs7fYzm1hXNPeRjv`. That value comes back in the `id` field of the `BetaManagedAgentsVault` object that `POST /v1/vaults` returns. It is separate from `display_name`, which is the human-readable label such as "Example vault". Tomás can therefore search the file for `vlt_` and add a comment with the vault's name next to the match.